A long chat session with Claude leaves less usage for coding in Apple's IDE, and heavy coding there leaves less for chatting. The reason is that one set of Claude usage limits, with a reset period of five hours, covers every platform. Claude in Xcode, available in Xcode 26, is one of the places that draws on this shared pool.